**`ping` from a `worker` container as a network plugin test**

Running `ping` between two sandbox pods of self-hosted Claude Managed Agents reveals whether the Kubernetes network plugin lets pings bypass network policies. Use two running pods in which no session has run a command:

```bash
kubectl -n cma exec <first-pod-name> -c worker -- ping -c 2 -W 2 <second-pod-address>
```

`100% packet loss` means that pings are blocked. A different error proves nothing, so fix it and test again. An answer shows a gap that no `egress.mode` closes: sandbox code can send data in a ping to any address. kube-router in k3s is one plugin with this behavior.